**Getting code 5 when my Windows app authenticates with the Zoom SDK, and sometimes a timeout. What should I check?**

Code 5 is `AUTHRET_NETWORKISSUE`. For that result or a timeout, the Windows authentication guide in the Zoom plugin, a partner-built Claude plugin in Anthropic's knowledge-work-plugins repository, suggests five things. Check the internet connection, and verify that zoom.us can be reached from a browser. Review the Windows Firewall settings. If the machine is behind a corporate proxy, proxy configuration may be needed. Finally, antivirus software can be disabled to test whether it is involved; the guide frames that as a temporary test.